Picture a user who clicks your sign-in button, changes their mind, and clicks it again later. In the Sign in with Claude beta, a back end that keeps the authorization values out of the browser treats each click as a separate request. It generates new values, posts them to `https://auth.claude.com/v1/oauth/par`, and saves `state`, `nonce`, the code verifier and the returned `request_uri` in that user's session. A successful call leads to the browser redirect, and a failed one leads to none. In Python with `httpx`, calling `response.raise_for_status()` before reading the body enforces that rule for the pushed authorization request.